**Q: How should I word a request so Claude gives me a plan for my marketing campaigns and not a recap of last quarter?**

Say so outright. Tell Claude that you need actionable recommendations for next quarter, not just historical summaries, and ask it to find the patterns and opportunities in the data: what's working, what's not, and where to reallocate resources. Name the deliverables too, since Claude can create Excel dashboards and Word documents from your campaign data. A request can close with lines such as: "Create a dashboard and analysis report. I need to know what to do differently next quarter."